**The `span.type` attribute in Claude Code traces**

`span.type` is present on every span that Claude Code exports through its beta OpenTelemetry tracing, and its value matches the name of the span. It sits alongside the standard telemetry attributes, which every span also carries. On top of that common set, each kind of span, such as `claude_code.interaction` or `claude_code.llm_request`, adds attributes of its own.